**Emem: agent memory tied to the physical world**

Emem is a plugin in the Claude marketplace, with its listing at claude.com/marketplace/plugins/emem. The listing opens by calling it "Signed-in memory for AI agents, grounded in the physical world." That description has two parts. One is memory for agents, held behind a sign-in. The other is a connection to real places, which appears in several of the features the listing names.

The first of these features is the world fact agent, an agent included in Emem that a user can ask about any place. According to the listing, every number can be cited by a token, meaning a reference that stands behind the figure. A second agent can check that token offline, so verification of a cited number is not limited to the agent that first asked the question.

Places come up again in a monitoring feature: the listing says that Emem can watch places for change. Asking the world fact agent is a question about a place, while watching follows what becomes different there.

Two further capabilities in the listing concern collaboration. A user can share sources with their own organisation and with partners, and work can be handed from one agent to another. More than one agent is therefore involved at two points in the description of Emem, once when an agent checks a cited number offline and once when work passes between agents.